After scaling her recruiting platform's Zoom service from one server to six, Hannah notices that background chores meant to run once now run on every server. Each instance refreshes the access token, and each starts the same repair sweep.

Such chores are shared singleton jobs, and the Zoom plugin's distributed meeting fallback reference (`anthropics/knowledge-work-plugins`) recommends guarding them with a distributed lock, one that all instances compete for. It names two examples: token refresh rotation and the reconciliation scheduler leader, the instance that polls Zoom to repair meetings whose state is lagging.

The reference's examples use a separate key for each job. The token broker acquires `zoom:s2s-token:refresh` before fetching a token, and the scheduler runs its sweep under `zoom:reconcile:leader`. Both use a 10,000 ms lock lifetime. For the token broker's lock, the reference suggests Redis or a Postgres advisory lock.